A music-practice app has two testing jobs this month. For its new chord-explanation feature on the Claude API, a developer is writing tests from nothing and figures a reviewer will catch any flaws later. For an older sight-reading feature, she has been handed a former colleague's test suite and plans to extend it immediately.

The eval health checklist applies to both in different roles. For the new eval, each item is a construction requirement: the runner (which executes cases), the grader (which scores outputs) and the case set should satisfy it by default, without waiting for someone to flag a problem. For the inherited eval, the checklist is a verification pass, completed before anything gets built on top.

In both cases she runs it once more before the first full paid pass.